A student pasted a setup command for GitHub into his terminal, got no error, and assumed he was done. Later, Claude Code couldn't reach his repositories. He had left the sample token text in place:

```bash
claude mcp add --transport http github https://api.githubcopilot.com/mcp/ \
  --header "Authorization: Bearer YOUR_GITHUB_PAT"
```

`claude mcp add` saves the configuration of an MCP (Model Context Protocol) server without checking its credentials. A placeholder such as `YOUR_GITHUB_PAT` is accepted at that moment, and the server fails to connect afterward. The way to verify is to run `/mcp` inside Claude Code and find the server's row. A checkmark means it connected. An ✘ marks a server with bad credentials, and its failure detail includes the HTTP status the server returned, such as a 401. He needs his real personal access token in that header.